Embedded websites is the MCP App capability that loads a developer's own website in an `<iframe>` inside the app, for example a product's editor or dashboard. An MCP App is interactive UI that an MCP server renders in a Claude conversation. The capability needs a connector backed by a remote server. For a directory connector it is available only under a Verified listing, and in custom connectors it isn't available in every organization.